**A token service with its own unusual handshake**

A translation agency routes the model calls of its self-hosted Claude Managed Agents server through a model gateway that takes short-lived tokens. Those tokens come from an older in-house service with a multi-step login. With the `oauth_exchange` credential supplier, the server normally trades a signed assertion at an OAuth token endpoint described in the `exchange` block. None of that block's extra fields (`client_id`, `scope`, `params`, `auth`) can express this login.

Leave `exchange` out, and let the callback you built do the work:

```yaml
inference:
  credentials:
    supplier: oauth_exchange
    assertion:
      url: "https://app.example.com/assertion"
      auth: { type: bearer_file, token_file: /etc/callback/token }
```

The callback now gets the access token itself, using whatever steps the in-house service needs, and returns that token in the `assertion` field of its reply. The server sends the value of that field to the gateway.